**Q: I assumed `client.beta().organization().rate_limits()` would let me update my org-wide limits, but I can't find `update` on it. Am I missing something in the Rust SDK?**

You aren't missing anything, because that method doesn't exist. In the Anthropic Rust SDK, the beta resource `client.beta().organization().rate_limits()` has one method, `list(RateLimitListParams)`. It calls `GET /v1/organizations/rate_limits`, and awaiting it returns `Page<BetaOrganizationRateLimit>`. You can read organization rate limits through it, but you can't change them there.

The `update` method for rate limits lives only at the workspace level, under `client.beta().organization().workspaces().rate_limits()`. There, `update(RateLimitUpdateParams)` sends `POST /v1/organizations/workspaces/{workspace_id}/rate_limits/{rate_limit_id}` and returns a `BetaWorkspaceRateLimit`. The two levels also use different return types: `BetaOrganizationRateLimit` for the organization and `BetaWorkspaceRateLimit` for a workspace.